**The limit on exchanges between Claude Code sessions on different computers**

The limit on exchanges between sessions on different computers changed in Claude Code 2.1.361 (January 6, 2027) from 10 round trips to 30 days, and `/config` gained a choice of days. The release also changed "Always deliver" and "stop asking" for messages between a user's sessions. Both stay in effect after a switch to bypass mode, a `/cd`, or a change to a folder's settings.